**Q: Someone told me the Windsor.ai plugin lets Claude answer reviews on a Google Business Profile. Is that true? Does it edit anything besides ads and social posts?**

It is true. The Windsor.ai listing in the Claude marketplace says the plugin can publish posts, reply to reviews, and update hours and listing details in Google Business Profile. Outside advertising and social media, the listing names further things that can be changed: Klaviyo flows, Salesforce records, GoHighLevel contacts and invoices, and Amazon Seller Central listings. As with the plugin's other actions, the listing says Claude asks the user to confirm each change before it runs.